A hobbyist beekeeper named Odile uses a hive-tracking service that isn't listed in Claude's Connectors Directory, though its maker runs a remote MCP server. She's on the Free plan and assumes she has to pay to link it.

She doesn't. Custom connectors, which connect Claude to a service through its remote MCP server, are available on Claude, Cowork and Claude Desktop for users on Free, Pro, Max, Ultra, Team and Enterprise plans. Free users are limited to one custom connector, so the hive tracker would take her only slot.

One caution applies: custom connectors can link Claude to services that Anthropic hasn't verified. Odile should connect only if the server comes from an organization she trusts, and she should review the authentication permissions carefully.